**Scheduled tasks in a Claude Cowork project**

Scheduled tasks are recurring runs that belong to a Claude Cowork project, the workspace tied to a specific stream of work. Typical ones are a Friday status pull, a pre-meeting brief and an end-of-month rollup. The user sets them up from a conversation inside the project, and they run with the project's context every time.